**Reviewing a pull request where the `hover` handler for Claude's browser toolset returns just a one-line string. Shouldn't it return a picture of the page?**

The handler is fine as written. Among the member tools of the browser use tool (`browser_toolset_20260801`), an `image` block is mandatory for two only: `screenshot` and `zoom`. The tab-management members (`new_tab`, `list_tabs`, `switch_tab`, `close_tab`) form a separate group and return exactly one `browser_state` block.

All remaining members, `hover` included, reply with a `text` block. That text is the member's output when it produces some, or a short acknowledgment of the action, along the lines of `Clicked element ref_2.` A picture on the `hover` result is allowed but optional.